**Organization data exports and Claude Tag**

An organization's data exports leave out Claude Tag session transcripts and memory. A transcript is the record of Claude's work in a Slack thread, channel, or direct message, and memory is the set of notes Claude saves from that work. An organization on the Enterprise plan that has the Compliance API enabled can list Claude Tag sessions and read their transcripts through that API.